Imagine an agent that reads a ticket into which someone has slipped a token. If a command passes that token along, the Claude Managed Agents (beta) sandbox can use it, even though you never issued it. The sandbox can also upload to any destination it is permitted to contact, for example by pushing commits or publishing a package. Both outcomes matter because the environment decides access host by host and ignores the type of operation. Listing a host in `allowed_hosts` opens it for writes as well as reads.